**`READ_MAX_BYTES`, `body=bytes` and other names retired in 1.x**

`READ_MAX_BYTES` becomes `DEFAULT_MAX_FILE_BYTES` in the `anthropic` Python SDK 1.x. Claude API code written for 0.x needs several similar edits: `BetaBase64PDFBlockParam` gives way to `BetaRequestDocumentBlockParam`, `body=bytes` to `content=`, and `Transport`, `AsyncTransport` and `ProxiesTypes` to the names from `httpx2`, the SDK's HTTP library on 1.x. All are breaking changes.

```text
READ_MAX_BYTES          -> DEFAULT_MAX_FILE_BYTES
BetaBase64PDFBlockParam -> BetaRequestDocumentBlockParam
body=bytes              -> content=
```